"Since it's broken anyway, let's redo it with a different template," suggests a developer on a tractor-parts lookup tool. Anthropic's access to the team's Amazon S3 bucket has been lost, and the missing roles had fixed names, one of them `anthropic-efs-ingest`.

An outage is no occasion for that migration. The bucket is customer-owned storage for Enterprise Frontier Safeguards (EFS, in beta), and when its IAM roles carry fixed names, the repair is to restore that same setup without moving it to a different setup file. The file the team originally deployed serves as the reference.

The method follows how the roles were made. Terraform users rerun the apply command from the file's header in the original folder, with the same region and values. CloudFormation users leave the stack untouched and contact their Anthropic account team at once. Custom tooling re-creates the same names, trust policies and permissions.